**Embedding a Form.io form in Angular**

Placing a Form.io form inside an Angular app with the `<formio>` component of `@formio/angular` raises several questions: how the component is mounted, what its event surface looks like, how to work with the live `Webform` instance, and how change detection behaves with zone.js compared with a zoneless setup. The Form.io plugin in the Claude marketplace covers these subjects in its formio-angular-form skill.